**What can an operator do to the work queue from outside?**

*We run Claude Managed Agents on a self-hosted environment, and I'm the one on call. What levers do I have?*

You have two. `stats` reports on the queue of work items that your workers claim, and `stop` ends one work item. Both come as SDK methods under `client.beta.environments.work`, as REST routes (`GET /v1/environments/{id}/work/stats` and `POST /v1/environments/{id}/work/{work_id}/stop`), and as the CLI commands `ant beta:environments:work stats` and `ant beta:environments:work stop`.

They are control-plane calls under the `managed-agents-2026-04-01` beta header, so they authenticate with `x-api-key` and not with the worker's environment key. Make them from a machine other than the worker host. An API key placed on that host is organization-scoped and would be exposed to the agent's tool calls.